The owner of a moving company has just hired a dispatcher and needs to give her access to the shared customer system, with rights only to the parts that she will use. The company works through the AI CRM by MakeBox plugin, listed in the Claude marketplace, and the relevant component is ai-crm-team. It explains three things that an owner does in the MakeBox MCP workspace: adding a colleague, allocating a paid seat, and assigning module permissions. Its role is explanation, and the person who takes these steps is the owner. For the new dispatcher, the owner would learn from ai-crm-team how to add her, how to give her one of the paid seats, and how to set her permissions by module.